**Worked example: a new Chronograph employee explains an API to a client**

Chronograph provides portfolio monitoring and analytics to institutional private equity investors and runs Claude Enterprise across its staff. Anthropic's case study reports that its new hires contribute in Week 2, compared with 2+ months before Claude. One episode from the case study illustrates that ramp-up.

**The task.** A junior member of the Client Management team, within two weeks of starting, explained Chronograph's GraphQL API to a client.

**The inputs.** The employee combined three things, two of them delivered through the Model Context Protocol (MCP), which connects Claude to business systems:

1. HubSpot MCP supplied context about the client.
2. Notion MCP supplied Chronograph's internal documentation.
3. Claude supplied its understanding of GraphQL.

**The result.** The case study says that the employee explained the API successfully.

**The wider pattern.** The Customer Success team uses a similar approach at scale, putting internal notes, email context, CRM data and product usage metadata into Claude's context windows to manage clients proactively. Claude's MCP integrations let HubSpot, Notion, Gmail and Google Calendar, once siloed, work together. Non-technical teams build their own real-time dashboards with Claude Artifacts and with shared prompts that understand business systems and data relationships, which eliminates Analytics team bottlenecks.

CEO Charlie Tafoya said that Claude has helped junior employees "ramp up and deliver impact beyond their traditional role boundaries." According to the case study, this AI-first operating model is a competitive advantage in client pitches, and Chronograph takes on more complex client needs and product development without traditional headcount scaling, improving unit economics.